# Worked example: reading a replaced Claude Code assignment list

An administrator replaces the list that maps user groups to Claude Code managed-settings profiles. The Claude Compliance API (`GET /v1/compliance/activities`) records the replacement as `org_claude_code_managed_settings_assignments_updated`. The excerpt below omits `actor` and the common fields, and its IDs and tags are placeholders.

```json
{
  "type": "org_claude_code_managed_settings_assignments_updated",
  "ranked": [
    {"group_id": "rbac_group_platform", "profile_id": "cmsp_alpha"},
    {"group_id": "rbac_group_mobile", "profile_id": "cmsp_beta"}
  ],
  "catch_all_profile_id": "cmsp_general",
  "previous_list_etag": "tag-before",
  "current_list_etag": "tag-after"
}
```

**What are the assignments now?** The optional `ranked` array is the new list, given in rank order. Every entry pairs a `group_id`, the user group's tagged ID (`rbac_group_...`), with a `profile_id`, the settings profile's tagged ID (`cmsp_...`). Here the platform group is listed first with `cmsp_alpha`, and the mobile group follows with `cmsp_beta`.

**What about a user in neither group?** `catch_all_profile_id` names the profile applied to users in no listed group, which is `cmsp_general` in this record. The field is optional. Had the administrator saved a list without a catch-all, it would be unset.

**Which version of the list did this replace?** The two etag fields are version tags for the assignment list. `previous_list_etag` is the tag immediately before the change and `current_list_etag` is the tag immediately after. Both are optional and can be null.

The activity reports a replacement of the list, covering the ranked mapping and the optional catch-all together, so `ranked` shows the new list rather than only the entries that changed.